**Q: How does the Common Room plugin for Claude organize the different kinds of account activity it looks at?**

The plugin's account-research skill ships a reference file, `signals-guide.md`, titled "Common Room Signal Types — Interpretation Guide". It groups account signals into four categories. Product signals are 1st-party and cover things like seat counts, logins and trials. Community signals are 2nd-party and include posts, forum threads and event attendance. Intent signals are 3rd-party, such as hiring, funding and tech stack changes. Relationship signals, the fourth group, cover meetings, open opportunities in the CRM and champion job changes. The plugin is partner-built and lives in the anthropics/knowledge-work-plugins GitHub repository, where it connects Claude to Common Room's MCP server.